A data journalist watching a research bot's live progress list sees a line appear when the model starts reasoning. She asks the developer to show the reasoning itself next to it.

That event does not carry it. According to the Chat SDK × Claude Managed Agents quickstart in anthropics/claude-quickstarts, the Managed Agents `agent.thinking` event is start-only: it says that the model is reasoning, not what it is reasoning about.

The quickstart forwards the event anyway, through the `TurnHooks.activity` callback, to the activity feed that the page tails while a turn runs. For detail about the work, the same feed carries `agent.tool_use` events with a short input hint, along with `agent.tool_result` events.